Scanning an extraction report, a medical coder notices that some rows end in a plain check mark, one says more, and two carry a warning sign. She wants to know which rows need her attention.

These marks come from the status column of the review table in the clinical-note-extract skill, in the healthcare plugin of Anthropic's anthropics/healthcare repository. For rows with a value, the legend has four entries:

- `✓` means the field is populated.
- `✓ validated` means a code was confirmed via MCP.
- `⚠ range` marks an out-of-bounds numeric value.
- `⚠ unvalidated` marks a code-typed field where MCP was unavailable or found no match.

In the skill's sample table, `primary_dx_icd10` holds J44.1 with the span "COPD with acute exacerbation" and the status `✓ validated`. A code marked `⚠ unvalidated` was not confirmed, for either of those two reasons.